**Reading a single role permission**

Each permission of a role answers three questions: what may be done, on which resource, and what kind of resource that is. The Claude API's List Compliance Role Permissions endpoint (`GET /v1/compliance/organizations/{org_uuid}/roles/{role_id}/permissions`) answers them with three strings per entry in its `data` array. The permitted action appears in `action`, the identifier of the affected resource appears in `resource_id`, and the resource's type appears in `resource_type`.